A scheduling assistant at a dance studio rereads the June calendar every minute just in case a class moved. Its developer, Kwame, would prefer to be told when something changes. The Model Context Protocol (MCP) provides `subscriptions/listen` for monitoring resources, the URI-addressed read-only data that a server exposes.

His client sends a `subscriptions/listen` request and lists the URIs to watch, such as `calendar://events/2027-06`, in the `resourceSubscriptions` filter. The request returns a stream of update notifications. Whenever a watched resource changes, the server delivers `notifications/resources/updated` on that stream, and the client can then fetch the contents again with `resources/read`.

This depends on server support: servers that offer update notifications for individual resources declare `"subscribe": true` in their `resources` capability.